A QA engineer asks Claude to forward an enormous test log to her other Claude Code session, and the send is refused. She suspects a bug.

Refusals are part of cross-session messaging, the Claude Code feature for passing text between a user's sessions. Claude Code declines to send a message that is too large, too frequent, or addressed to a target it won't deliver to. Examples include:

- The message is over the size cap.
- A rapid burst to a session on this machine has reached what that session's inbox accepts.
- A session beyond this machine is listed as unable to receive cross-session messages.
- The reply target on this machine fails a safety check, such as being symlinked.

If size was the cause, she can ask Claude to send a summary of the failures in place of the full log.